**The cost endpoint of the Claude for Government Analytics API says one person's `amount` is "288.678000". Did she really spend $288 in a week? And what discount does `list_amount` show?**

She didn't. `amount` is in US cents, so `"288.678000"` is about $2.89. The `"currency": "USD"` beside it doesn't make the unit dollars:

```json
"cost": {
  "currency": "USD",
  "amount": "288.678000",
  "list_amount": "288.678000",
  "requests": 73
}
```

Both `amount` and `list_amount` are strings, so convert them to numbers before doing arithmetic, and divide by 100 for dollars. Comparing the two won't reveal a discount, because `list_amount` equals `amount`. Either way, the figure is an estimated cost and not your invoice.